"Company 101" is the name that Anthropic's initiating-coverage skill gives to the content of its Task 1 company research, a document of 6-8K words. In the Task 5 (Report Assembly) workflow, Claude is told to copy all of that Company 101 content verbatim into the final equity research report. The initiating-coverage skill belongs to the equity-research plugin in the anthropics/financial-services GitHub repository, and Task 5 is the step that combines the outputs of Tasks 1-4 into one DOCX report.